**Q: New hire here! I've been added to our Google Cloud project for Claude Models on Google Cloud (Anthropic managed), but I can't get into the Claude Console, and my config has a blank for the workspace. Am I stuck?**

You're not. Ask someone who can open the Claude Console to send you the workspace ID. They'll find it under **Settings > Workspaces**, and it starts with `wrkspc_`. Of the three predefined IAM roles for Claude Models on Google Cloud (Anthropic managed), only `roles/claude.admin` on the project opens the Claude Console, so a colleague with that role is a good person to ask.

Once you have the ID, you can set it for the SDK client and the `ant` CLI:

```bash
export ANTHROPIC_GOOGLE_CLOUD_WORKSPACE_ID="wrkspc_01AbCdEf23GhIj"
```